Lucía installed a plugin for her team's documentation site from the main project folder. She now wants to run a second Claude Code session in the terminal on a separate copy of the files, and she assumes she will have to install the plugin again there.

A second install isn't needed when the settings line up. The separate copy is a git worktree, a working directory with its own files and branch that belongs to the same repository. In a Claude Code CLI session, plugins installed at project scope from the main checkout also load in a worktree of that repository, provided the worktree's `.claude/settings.json` file enables them.

If the plugin is missing from the worktree session, Lucía should open `.claude/settings.json` inside the worktree and check that it enables the plugin. The behavior is the same for worktrees made with `--worktree` and with `git worktree add`.